# Device identity and the three Entra sign-in flows

Microsoft Entra Conditional Access policies can require a compliant device, a managed device, or token protection. These policies evaluate a device identity claim, and the sign-in flows of Claude Desktop on 3P differ in whether they carry it.

**Device-code sign-in** never carries the claim.

**Browser sign-in** carries it conditionally. The browser itself has to be integrated with device identity. Microsoft Edge signed in with the work account on an Entra-joined Windows device qualifies, and so does a macOS browser with Microsoft's Enterprise SSO integration deployed.

**Brokered sign-in** always carries it. The OS identity broker is Web Account Manager (WAM) on Windows; on macOS it comes from Intune Company Portal together with the Microsoft Enterprise SSO plug-in. Linux has none. Because the claim is always present, the broker satisfies these policies on any supported device with no dependence on browser configuration, which makes it the most reliable flow for them.

Two further obstacles don't affect the broker. Some network policies block a loopback redirect, meaning a redirect to `localhost` or `127.0.0.1` on the device, and brokered sign-in needs no such redirect. Conditional Access policies that block the device-code authentication flow also leave brokered sign-in untouched.

The broker changes where the credential lives as well. The operating system's broker keeps it and renews it silently from the device's primary refresh token. Claude Desktop records only a reference to the account that signed in and holds no refresh token. The exception is a sign-in that falls back from the broker to the browser.